**What is the National Domestic Workers Alliance, and how many people does it actually represent?**

The National Domestic Workers Alliance (NDWA) is an organization that works for the respect, recognition, and rights of nannies, house cleaners, and home care workers. Anthropic's customer case study about NDWA describes it as founded 19 years earlier. Over that time it has built a community of roughly 400,000 workers. The wider domestic workforce is much larger: the Economic Policy Institute estimates it at 2.2 million people, most of them women and many of them immigrants. The 400,000 figure refers to NDWA's own community, while the 2.2 million figure covers the whole workforce it serves.